Revoking Google Cloud access on Claude Models on Google Cloud (Anthropic managed) does not stop a Claude Managed Agents (beta) session that is already running. Google Cloud IAM controls access on this platform, yet the session carries on after the revocation. To halt it, begin by sending a `user.interrupt` event by itself, which stops the model response immediately, although a running tool call can complete first.